Being unable to open pull requests on the Model Context Protocol (MCP) specification repository does not stop a person from authoring a Specification Enhancement Proposal (SEP). Someone else opens the pull request, names that person as the author, and the SEP is numbered from the pull request in the normal way: PR #1850, for example, yields SEP-1850. The people who can step in are one of the working group's leads or the SEP's sponsor.